**Q: I already set an audience over in Okta. Is there any reason to repeat it in the Claude Console rule, and what value would I use?**

A: Yes, repeat it. The Okta setting and the rule setting do separate jobs in Workload Identity Federation. On the Okta custom authorization server, the audience `https://api.anthropic.com` determines the `aud` claim that issued access tokens carry. In the Anthropic federation rule, pinning `audience` inside `match` makes Anthropic reject tokens issued for a different audience.

Use the same value you configured on the authorization server:

```json
"match": {
  "subject_prefix": "0oa1b2c3d4e5f6g7h8i9",
  "audience": "https://api.anthropic.com"
}
```

Keep `subject_prefix` set to the service app's full Client ID as well, since a rule without it matches every service app on that server.